The nightly job for a parking-app support summarizer stopped starting sessions right after an administrator disabled agent-written background scripts for the whole server.

On self-hosted Claude Managed Agents, those scripts are dynamic workflows (beta). While they are off, a session can't be started with an agent that still has them, and an agent of multiagent type `multiagent_20261001` has them unless its definition turns them off.

Two steps, meant to come before the server-wide switch, keep agents working. First, list the agents, find those of type `multiagent_20261001`, and have their owners turn workflows off in the agent's workflow settings. Second, wherever a scheduled deployment or a client uses an earlier version of one of those agents, ask its creator to switch to the new version.